The PR link in Claude Code's footer, such as "PR #446", appears when you work on a branch with an open pull request. Its colored underline shows the review state:

- Green: approved
- Yellow: pending review
- Red: changes requested
- Gray: draft

`Cmd+click` on macOS or `Ctrl+click` on Windows and Linux opens the pull request in your browser. The badge disappears once the pull request merges or closes. For GitHub repositories, it needs a GitHub token.